The README for the knowledge graph evaluation in Anthropic's claude-cookbooks repository describes how relation scoring could be made stricter. The existing scoring matches only a relation's two endpoints and ignores the predicate, the wording that labels the link. For stricter scoring, the README says, a user would add a predicate-similarity check. Its example of such a check is one Claude judge call per candidate pair.